**After an error at wake-up, how can my event handler predict whether the open scripts will live?**

Use the reason on the idle event. This applies in Claude Managed Agents (beta) with async tools when an `exhausted` error from outside a model request (a `session.error` with `retry_status` type `exhausted`) comes as the server starts to run a thread again.

| Idle reason | When it appears | Open scripts |
| --- | --- | --- |
| `requires_action` | The thread was at `requires_action` and a call still waits on you | Stay open |
| `retries_exhausted` | You answered the last waiting call, or the server resumed work on a `running` thread | All end when the thread next runs, even those that wait on you |

With `requires_action`, what you just sent stays unread until the thread's next input.